A finance analyst named Oren wants a dashboard that pulls his company's Zoom Phone billing information, and he asks the developer whether the same tool could also edit it. The developer opens `granular-scopes.md`, the OAuth scope reference in the Zoom plugin for Claude (anthropics/knowledge-work-plugins), and finds two endpoints in the Zoom Phone Billing Account group. Both use the `read` action.

"Get billing account details" lists `phone:read:billing_account:admin` and `phone:read:billing_account:master`. "List billing accounts" lists `phone:read:list_billing_accounts:admin` and `phone:read:list_billing_accounts:master`.

That group has no write, update or delete scope, so the endpoints listed there are read-only, and neither has a form without a suffix. The developer tells Oren that these two endpoints can supply the dashboard with a list of accounts and the details of each, but not edit them.